`recordings_list` on the Zoom MCP server requires the scope `cloud_recording:read:list_user_recordings`, and `get_recording_resource` requires the scope `cloud_recording:read:content`. A scope is a permission carried by the access token. Both pairings are marked as server-required in the "Common Errors — Zoom MCP Server" guide that comes with the partner-built Zoom plugin for Claude, which lists them for cases where either recording tool fails on scope.